Editorial commercials work, the QuickDesign skill argues, because of a planned beat progression. The first segment hooks attention and sets up the world through a specific action. The second delivers the punchline and is justified only if the picture meaningfully changes, for example by a turn or a new element entering the frame. The third resolves things by recalling the opening, landing the CTA (call to action) and ending on the brand mark. The skill's narrative-arc reference names these beats Open, Reveal and Close.